For a full view across every Claude deployment it runs, an organization can turn to the Compliance API, because audit log events are included in it. The Claude Help Center article "How to access audit logs" lists which events audit logs record. In a Claude Enterprise organization, the Primary Owner enables this API from Organization settings > API.